**Turning on the Cyber Verification Program in Claude Enterprise**

The Cyber Verification Program (CVP), which relaxes Claude's cyber safeguards for verified security professionals, stays off in Claude Enterprise until it is assigned to a role. An Owner or Primary Owner signs in, opens Organization settings > Programs, and selects "Give access" beside the approved tier. They pick a role or type a name for a new one, add the groups that need access, check the total, and select "Give access." The tier's status should then show "Active." Selecting the tier's name lists who has access.